The business-pulse skill, part of Anthropic's small-business plugin in the GitHub repository anthropics/knowledge-work-plugins, produces a one-page business snapshot for an owner, called the pulse. When it flags risks, it instructs Claude to make every entry name a specific record and a next step. The skill calls a line like "some overdue invoices" useless. Its model of an actionable entry is "USD 3,400 from Acme Corp, 47 days overdue, no response since Mar 12", which gives the amount, the customer, the days overdue and the date of the last response.